A type checker flags two lines in a Python service that writes subtitles for cooking videos, right after the `anthropic` package goes to 2.0.0. Both lines look up Claude models and pass a list of betas.

Version 2.0.0 is the first Python SDK to use Claude API version `2026-10-21`. In it, `client.models.list()` and `client.models.retrieve()` no longer accept `betas`, and running the flagged lines raises a `TypeError`. The `betas` key is also gone from `anthropic.types.ModelListParams`, so any dictionary annotated with that type should drop it.

To keep sending beta headers, call the same methods through `client.beta.models`:

```python
# Before
page = client.models.list(betas=[beta])

# After
page = client.beta.models.list(betas=[beta])
```

`retrieve()` moves the same way. Results from the beta methods are `BetaModelInfo` objects instead of `ModelInfo`, so update annotations that name the old type.